# Questions about the Claude Code chat panel in VS Code

**Can the panel stay in view while I edit?**
Yes. Run **Claude Code: Open in Side Bar** from the Command Palette. The alternative, **Claude Code: Open in New Tab**, opens a new conversation as a tab beside your files. The place you pick becomes the default.

**I selected lines in a gitignored file. Why did my message not include them?**
The Claude Code VS Code extension normally adds selected text to chat panel messages. For files git ignores, it adds at most the path while `search.useIgnoreFiles` (VS Code) and `respectGitIgnore` (extension) are both on, as they are by default. Workspace files matching `files.exclude` or `search.exclude` get the same treatment.

**Does that filter cover the terminal?**
No. With the Claude Code CLI running in VS Code's integrated terminal, Claude can receive text you select in those files.

**How do I compact the conversation?**
That depends on **New Look**, the extension setting that changes the design of the chat panel and sessions list. With it on, click the context indicator and then **Compact**. With it off, just click the indicator.

**Where do I configure or remove a plugin?**
Find its row in `/plugins`. New Look puts these tasks under **More actions > Configure options** and **More actions > Uninstall**. Without New Look, use the gear icon and the trash icon respectively.

**Why did changing the diff size also resize code blocks?**
`chat.editor.fontSize` (Claude Code v2.1.300 or later) sets diff size in pixels, and with New Look on, a size you set there also covers code blocks and tool output. Their typeface comes from `chat.editor.fontFamily`.